"Runbook: OOMKilled / OutOfMemoryError", the sample runbook at `managed_agents/example_data/sre/runbooks/oom.md` in Anthropic's claude-cookbooks repository, ends with a two-sentence fix: "open a PR against the infra repo with the corrected limit. Do not hot-patch the live deployment." PR means pull request, the infra repo is the infrastructure repository, and the limit is the container's memory limit from the Kubernetes deployment manifest. The runbook is example SRE (site reliability engineering) data for the Claude Managed Agents cookbooks.